**Combined discounts and enterprise payment on the Claude API**

An organization planning to use the Claude API at volume faces two separate money questions: how to reduce the amount it owes, and how to pay that amount.

On the first question, two features reduce the price of tokens. Prompt caching cuts the cost of context that is sent repeatedly, such as a long reference document that accompanies many requests. The Batch API gives a discount on work that can wait. A common assumption is that only one discount applies at a time, but these two can be combined. A workload that is both repetitive and non-urgent, such as classifying a large archive against one fixed set of instructions, can use both features and cost significantly less than the same work sent as standard calls. Volume discounts might also be available to high-volume users, and they are negotiated case by case.

On the second question, the options depend on the account. A standard account pays by major credit card and handles its cards and credit purchases on the Billing page of the Claude Console, at `platform.claude.com/spending/billing`. An enterprise customer has more choices, since it can arrange to be invoiced or to use other payment methods.

Before either question is settled, the organization may want to test the API on its own tasks. The Claude API has no self-serve trial to rely on, so a company evaluating it for enterprise use contacts Anthropic sales through `claude.com/contact-sales` to ask about one.